**Q: This is odd. I run `claude update`, it says `Checking for updates`, and then nothing happens. `claude doctor` prints nothing at all, and part of `/status` is empty. Is my network blocking Claude Code?**

If your Claude Code version is older than v2.1.214, look at your shell config paths. Both commands scan files such as `~/.zshrc` and `~/.bashrc` for a stale `claude` alias. On those older versions, a directory sitting at one of those paths made both commands hang. Your symptoms match that bug: `claude update` froze immediately after `Checking for updates`, `claude doctor` froze without output, and the System diagnostics section of `/status` stayed blank. Moving the directory aside or getting v2.1.214 or later resolves it.